# A note to a new teammate on our Claude Opus 4.5 contact extractor

Welcome aboard. Our extractor calls the Claude API with `claude-opus-4-5-20251101` and uses structured outputs, which means each request carries a JSON schema for the answer. Opus 4.5 belongs to the group of Claude 5.5 and earlier models (Claude Mythos Preview plus every model numbered 5.5 or lower), and four behaviors of that group tend to surprise newcomers.

Your first run with a schema that you just wrote will feel slow. The API turns each schema into a grammar, and the first request that uses a particular schema waits for that compilation. The result is then cached.

You can polish the wording inside the schema without losing that cache. Take this property:

```json
{ "email": { "type": "string", "description": "Work address" } }
```

Rewriting "Work address" as "The contact's business email address" touches only a `description` field, so the cached grammar survives. Adding a `phone` property alters the structure, and a structural edit invalidates the cache.

Thinking is compatible with the schema. On Opus 4.5 and the other models in this group, grammar state resets between sections of the response, so the thinking section isn't bound by the schema.

Finally, don't expect a model alias to carry us into the newer generation. A request that includes a schema leaves the 5.5-and-earlier group only when someone names the later model, either in `model` or in a `fallbacks` entry for server-side fallback. If we decide to try `claude-opus-5-6`, one of us has to write that name into the request.